**Async Python requests through a proxy that wants the old key header**

An async Python application whose proxy reads `X-Api-Key` can rewrite each request before it leaves, including retried ones. The Anthropic Python SDK for Claude API version `2026-10-21` puts the key in `Authorization`, so the rewrite checks for that bearer value, deletes the header, sets `X-Api-Key` and returns the request.

```python
import httpx2
from anthropic import AsyncAnthropic, DefaultAsyncHttpxClient


def send_x_api_key(request: httpx2.Request) -> httpx2.Request:
    if request.headers.get("Authorization") == f"Bearer {api_key}":
        del request.headers["Authorization"]
        request.headers["X-Api-Key"] = api_key
    return request


client = AsyncAnthropic(
    api_key=api_key, http_client=DefaultAsyncHttpxClient(auth=send_x_api_key)
)
```

The synchronous `Anthropic` client uses `DefaultHttpxClient(auth=send_x_api_key)` instead. In both cases the hook is the HTTP client's `auth` argument.